**Worked example: planning a trip with two travel apps connected to Claude**

Priya has linked two outside services to Claude as connected apps: Booking.com and TripAdvisor. She opens a conversation and writes, "Help me plan a trip."

*Step 1: two apps qualify.* Either app could handle the request. Claude doesn't silently default to one of them. It shows both Booking.com and TripAdvisor and lets Priya pick.

*Step 2: Priya reads the list.* She wonders whether the app that appears first paid for that position. It did not. The order reflects what is likely useful to her, not partnership arrangements. More broadly, Claude takes no payment to recommend any connected app, so there are no sponsored rankings, no paid placements and no advertising. Both apps appeared because they match what she asked for.

*Step 3: she chooses.* Priya selects Booking.com, and Claude proceeds from there with the app she picked.

*Step 4: the plan reaches a reservation.* Suppose the planning leads to something Priya wants to book. Claude doesn't transact on its own, so it checks with her before it books, buys or reserves anything on her behalf. In a connected app that has a booking or purchase flow, she confirms the details before anything is finalized.

Priya therefore made two decisions in this exchange: which app Claude would use, and whether the booking would go through with the details shown.